Each display goal maps to an aspect ratio option in the Windows rendering example of the partner-built Zoom plugin for Claude. Showing the full video, with letterboxing or pillarboxing, calls for `ZoomVideoSDKVideoAspect_Original`. Full coverage, at the risk of cropping, comes from `ZoomVideoSDKVideoAspect_FullFilled`. Preserving the aspect with black bars is the job of `ZoomVideoSDKVideoAspect_LetterBox`. A smart crop, listed as the balanced choice for the Zoom Video SDK Canvas API, is `ZoomVideoSDKVideoAspect_PanAndScan`.